The `debug-zoom` skill belongs to the Zoom plugin for Claude, a plugin for planning, building and debugging Zoom integrations. Its description states when it applies: "Use when auth, API, webhook, SDK, or MCP behavior is failing and you need a ranked hypothesis list plus verification steps." A ranked hypothesis list is a set of plausible causes ordered by likelihood, and the verification steps let the user confirm that a fix worked.